**Q: I installed Anthropic's cwc-makers plugin and see a skill called cardputer-buddy. What is it for, and when does it come into play?**

The cardputer-buddy skill ships in the cwc-makers plugin, which lives in Anthropic's claude-plugins-official GitHub repository and handles onboarding for the Code-with-Claude Makers Cardputer kit. Its job is iterating on the MicroPython app bundle that runs on the M5Stack Cardputer-Adv. That bundle has three apps: Claude Buddy, Snake and Hello.

Timing matters, because the skill assumes the device has already been provisioned. Provisioning is the work of the plugin's other skill, m5-onboard, which detects the device, flashes it and installs the apps. Once m5-onboard has done that, cardputer-buddy covers the later changes to the bundle.